**Q: Last week Claude built me a project tracker in its own window beside the chat. Do I have to dig up that old conversation to find it again?**

That depends on your plan. The tracker is an artifact, Claude's term for a standalone output such as a document, deck, design or dashboard. On paid Claude plans, an artifact isn't tied to the conversation that produced it. Everything you make is saved in the Artifacts tab, where you can reopen it later, keep editing it and share it with others. The conversation is where you create, and the Artifacts tab is where the outputs live.

On the Free plan it works differently: an artifact stays with the conversation that created it, so you would go back to that chat.